The computer use tool gives Claude screenshot, mouse, and keyboard control of a desktop, and on Amazon Bedrock (bedrock-runtime) it has available status in the Messages API for these models: Claude Fable 5.2, Mythos 5.2, Fable 5.1, Mythos 5.1, Fable 5, Opus 5.6, Opus 5.5, Opus 5, Opus 4.8, Sonnet 5.6, Sonnet 5.5, Sonnet 5, and Haiku 5.5. Claude Mythos 5 does not appear among the supported models for bedrock-runtime.